**Q: I'm new to this space. Where does brand.ai say all of this is heading in the long run?**

Brand.ai, which built its brand management platform on Claude, wants to replace the brand book, the static document that sets out a brand's guidelines. Co-founder Chelsey Susin Kantor said in Anthropic's case study on the company, "We want to build something that makes traditional brand books obsolete." She described the goal as "a dynamic system where brands can grow and adapt while staying true to their core identity." Co-founder Michael Carter made a prediction about organizations. He said that enterprises waste countless hours in "meetings about meetings," buried under layers of brand bureaucracy, and that AI tools will eliminate that overhead and free teams to build stronger brands.